**Q: Creating a Zoom Events session uses a `write` scope, so creating polls or adding interpreters for that session must be `write` too, correct?**

Not for these two. Polls and interpreters each have a combined "create or update" endpoint, and both use `update` scopes. In the granular OAuth scopes reference of the partner-built Zoom plugin (in Anthropic's knowledge-work-plugins repository), "Create or update session polls" is listed with `zoom_events:update:session_poll`, and "Create or update session interpreters" with `zoom_events:update:session_interpreter`. Listing them takes read scopes with plural names: `zoom_events:read:list_session_polls` and `zoom_events:read:list_session_interpreters`. Each of the four scopes is also available with an `:admin` suffix, for instance `zoom_events:update:session_poll:admin`.